A developer at a property management firm is building a lease assistant that sends the same long tenant handbook with every question. She plans to use prompt caching on the Claude API, which stores a prompt prefix so later requests can reuse it, but her budget spreadsheet assumes that storing the handbook costs the same as sending it normally.

It costs more. Tokens written to the cache are billed as a multiple of the model's base input price, and the multiple depends on the TTL, meaning the entry's lifetime. A write with a 5-minute TTL costs 1.25 times base input, and a write with a 1-hour TTL costs 2 times base input.

On Claude Opus 5.6, where base input is $4 per million tokens, her spreadsheet needs $5 per million for 5-minute writes and $8 per million for 1-hour writes.